A travel-planning bot stores each turn in its own `Message` class and converts those objects to JSON before calling the Claude API. When Claude Haiku 5.5 responses report dropped reasoning, the developer dumps the `Message` objects for two consecutive turns. They look identical.

That dump is taken at the wrong place. Claude Haiku 5.5 has preserved thinking: the API checks that the conversation preceding each `thinking` block matches what originally produced it. A lossy round trip through an app's own message types can fail that check, and a capture made from those same objects hides exactly the re-serialization at fault.

The fix for the diagnosis is to capture at the HTTP layer where possible. An SDK hook, a logging transport or a proxy all work, since each records the request body as it goes over the wire. The developer adds a logging transport and compares those bodies.